Getting day-by-day usage figures from the Zoom REST API takes a year and a month: the query parameters `year` and `month` are both required, according to the REST API Reports reference of the partner-built Zoom plugin in anthropics/knowledge-work-plugins. They accompany a GET request to the following path:

```bash
GET /report/daily
```

The plugin's reference calls this endpoint the Daily Usage Report.